A freelance developer named Tomás is wrapping a payments API for an agent and faces two decisions: which of dozens of operations to build, and what to call the server. The Implementation Quality checklist in the Python MCP guide of the mcp-builder skill (anthropics/skills repository) addresses both.

Its first item is "FOCUSED IMPLEMENTATION: Most important and valuable tools implemented", so Tomás picks the operations that matter most. Every tool he keeps needs a descriptive name and documentation. The server name must follow the format `{service}_mcp`, lowercase with underscores; the guide's examples include `stripe_mcp`, `github_mcp` and `jira_mcp`. If his API is Stripe, he initializes the server with FastMCP, the high-level framework in the MCP Python SDK:

```python
from mcp.server.fastmcp import FastMCP

mcp = FastMCP("stripe_mcp")
```